**Not proven versus expired: two results when checking a DNS record**

**Not proven**, still showing for a Linked billing app's domain after **Check**, signals that the DNS change isn't in effect yet. Close the dialog box, then later publish again or redo the same edit to the live app; the Claude Console supplies the identical record until it expires. Expiry comes 30 days after the record was first displayed. If **Check** reports it, click **Get a new record** and add that one to DNS. Linked billing is part of the Claude Platform OAuth beta.